**Am I right that a Claude Enterprise smart report gathers its suggestions in one place, and that I can pass a single finding to someone else?**

Yes on both points. Each smart report, the Claude Enterprise feature that analyzes a sample of a team's transcripts, has one consolidated list of recommendations. That list includes recurring workflows to turn into skills and rules to add to your code repository. Any finding can be shared as an artifact with the people who can act on it, so a recommended repository rule, for example, can go to whoever maintains that repository.